After adding a block of his own to a generated file in anthropic-sdk-python, a careful programmer wants to leave a note above it telling future readers that a person wrote it. A few lines down, in the block he is editing, someone has left a similar note.

The repository's CLAUDE.md calls such notes provenance comments and bans them. Contributors are told not to add a comment that marks code as hand-written or mentions Stainless, and to remove such a comment from a block they are already editing. He therefore leaves his note out and deletes the old one. Ownership of a line is checked in git, by diffing a file against the commit named in a `Stainless-Generated-From: <sha>` trailer, which holds the generator's output with no custom code.